**My agent reads a lot of big files, and those tool outputs are eating its context. I'm new to the Claude API. Can I drop the old outputs without summarizing the whole chat?**

Tool-result clearing does that. It is the `clear_tool_uses_20250919` edit in the Claude API's `context_management` setting, and it operates only on tool results in the current context window. Old results are dropped while the record that each call happened is kept, which targets exactly the problem you describe: tool-result bloat.

The trade-off is that a cleared result is gone from context. If the agent needs that file's contents again, it must re-fetch them by calling the tool again, so clearing suits re-fetchable results such as file reads. Compaction, the feature that summarizes the whole conversation, is the one that covers all in-session growth.